A .NET developer at a logistics company was tidying up her team's dependency spreadsheet. One row listed Anthropic.Mcp, a package the team pulled in alongside Anthropic's main C# client, and the columns for version and release date were still blank. Her lead wanted both filled in before the quarterly review.

Anthropic.Mcp is a package that belongs to the Anthropic C# SDK, which lives in the repository anthropics/anthropic-sdk-csharp. Its version 1.0.0 was released on 2026-10-21. She entered 1.0.0 and 2026-10-21 in the row and recorded anthropics/anthropic-sdk-csharp as the place the package comes from.

She added one note in the comments column. The 1.0.0 release of Anthropic.Mcp carried breaking changes: it added support for the new API version 2026-10-21, and it required the `Anthropic` package at 13.0.0 or later.